A game studio's analyst compares November 2026 with January 2027. In both months, staff started sessions outside any project and filed them into projects afterward. November shows that early usage under projects, while January leaves it unassigned.

A cutoff date in Claude Platform's Usage and Cost Analytics API explains this (reports by project are in beta, header `analytics-usage-cost-2026-08-24`). Usage with no project when it occurred stays in the rows with no project, unless it is from before December 15, 2026 (UTC).

Unassigned usage from before that date can be listed under the project that its session had when the data was last calculated. This happens only if that project's ID starts with `claude_proj_`. Otherwise, the usage is in the rows with no project. When reading `group_by[]=claude_project_id` results, the analyst treats the two sides of the date differently.